`ANTHROPIC_FEDERATION_RULE_ID`, `ANTHROPIC_ORGANIZATION_ID`, `ANTHROPIC_SERVICE_ACCOUNT_ID`, `ANTHROPIC_WORKSPACE_ID` and `ANTHROPIC_IDENTITY_TOKEN_FILE` are the environment variables that configure Workload Identity Federation (WIF), the Claude API's authentication by short-lived identity tokens, when an Anthropic SDK client is constructed without arguments. Anthropic recommends this form for production: the container image is identical everywhere, and each environment injects its own values. Confirm that `ANTHROPIC_API_KEY` is unset, because a leftover key silently overrides federation. In Python, the construction is:

```python
from anthropic import Anthropic

client = Anthropic()
```